A user who types "is my thesis still intact", "thesis check" or "review my positions" is using trigger phrases for a specific equity-research skill, and so is one who writes "update thesis for [company]" or "add data point to [company]". These requests match the skill's stated uses: folding new information into a thesis, revisiting why a position is held, and confirming that the thesis still holds. That skill is thesis-tracker, published by Anthropic in the anthropics/financial-services GitHub repository.